A veteran engineer mentoring a junior team hears the same worry every week: if AI agents write the code, is the company's aim to do without people altogether? He would like an answer that he can attribute to someone other than himself.

The conclusion of Anthropic's 2026 Agentic Coding Trends Report gives him one. It says the key to success with agentic coding lies in understanding that "the goal isn't to remove humans from the loop—it's to make human expertise count where it matters most." Agentic coding is the report's term for development grounded in orchestrating agents that write code. The same report says humans are still reviewing the code and describes the work as highly collaborative. The mentor can present this as Anthropic's stated view of what organizations should aim for.